Step one of a setup guide at a drone photography company says "create a key," and the developer drafting it suspects something is missing. The guide is for teammates who will pull Claude organization events into an internal timeline.

The missing step comes first: the Compliance API must be enabled for the organization. After that, the team creates either a Compliance Access Key, which has scoped permissions, or an Admin API key.

Both key types can retrieve, filter, and paginate the shared Activity Feed at `GET /v1/compliance/activities`, which is open to any key carrying `read:compliance_activities`. A standalone Claude Console organization, one with no parent organization, uses Admin API keys. Chats, files, and session transcripts require a Compliance Access Key.

Organizations on Claude Platform on AWS or Claude Models on Google Cloud (Anthropic managed) don't create these keys; they read the feed with their platform's credentials.